Nadia is drafting an on-call policy for a ticketing startup and needs to define which vulnerabilities justify waking someone at night. She wants to reserve that for the top rating and needs to know exactly what earns it.

Her team uses Claude Security, in beta for users on Claude Enterprise plans, where the highest of four severities is Critical. A Critical finding is exploitable over the network by anyone. It requires no login, no action by a victim, and no special conditions. It also lets the attacker both read and change data. The typical example is unauthenticated remote code execution in an internet-facing service. Claude Security applies this rating per finding, according to how exploitable the issue is in her codebase, and Claude uses the project's threat model to assess it.